A museum's audio guide reads Claude's descriptions aloud, and visitors wander off before each clip ends. Hoping for briefer narration, the developer stepped `output_config.effort` down from `high` to `low` on Claude Opus 5. Clip lengths did not drop consistently.

Effort is the wrong tool for this goal. On Claude Opus 5 it controls thinking volume, the amount of reasoning the model does, and not the length of the visible reply. Changing it does not reliably shorten responses. Length belongs in the prompt, as in this Python SDK call:

```python
client = anthropic.Anthropic()

response = client.messages.create(
    model="claude-opus-5",
    max_tokens=4096,
    messages=[{
        "role": "user",
        "content": "Describe this bronze helmet in three short sentences: ...",
    }],
    output_config={"effort": "medium"},
)
```

The effort level can still be chosen for token cost and response time, wherever evals show that quality holds.